**Locating Slack IDs, settings and timestamps in a channel read**

To tie an audit row back to Slack, use `slack.workspace_id` and `slack.channel_id`. Whether Claude is on, and with which model, is under `settings`:

```json
"settings": {
  "enabled": false,
  "instructions": "Be brief.",
  "model": "claude-opus-5-6",
  "environment_id": null,
  "guest_policy": { "type": "restrict" },
  "reply_mode": null
}
```

With inherited values requested, `sources` repeats those six keys and gives each origin. These parts, plus an `slch_` `id`, `created_at` and `updated_at`, make up the `slack_channel` object of the Claude Tag API, an Enterprise-only beta.